Putting bold, italic or a link on the intended words of a Zoom chat message depends on counting positions correctly. Counting begins at zero, and the unit is the character, not the byte, a point that the Windows chat example of the partner-built Zoom plugin includes among its common pitfalls. The rule governs the start and end values given to style methods such as `SetBold(start, end)` and `SetItalic(start, end)` on the Zoom Meeting SDK's message builder, `IChatMsgInfoBuilder`.

```cpp
builder->SetContent(L"Check out this website for more info");
builder->SetBold(10, 22);  // "this website" begins at character 10
```